**Glossary: four terms in Claude computer use integrations**

The computer use tool gives Claude screenshot, mouse and keyboard control of a desktop environment. Four terms come up often when integrating it.

**Beta header.** This is a value sent with a request to unlock experimental features and new model capabilities before they join the standard Claude API. Computer use has two: `computer-use-2025-11-24` and `computer-use-2025-01-24`. An earlier tool version needs its header on every request, and the SDKs take it through `betas` in the beta namespace (C# and Go use `Betas`, Java `.addBeta()`, Rust `.add_beta()`).

**Beta model.** This is an older model whose computer use support is still in beta, so each request must carry the matching header. Claude Opus 4.7, Claude Opus 4.6, Claude Opus 4.5 and Claude Sonnet 4.6 take `computer-use-2025-11-24`. Claude Haiku 4.5 takes `computer-use-2025-01-24`.

**Client-side tool.** The developer's application executes this kind of tool. Computer use is one, so screenshots and files are captured and kept in the developer's environment rather than by Anthropic. Anthropic processes screenshot images and action requests in real time as part of each API call. Requests to `/v1/messages` with the `computer` toolset or tool are eligible for zero data retention, with restrictions for Covered Models, and for HIPAA readiness.

**SDK computer toolset.** The Python and TypeScript SDKs include this class, in beta, for `computer_toolset_20260801`. With it, the SDK runs the loop and also runs the approval callback that the developer supplies. It works with a driver taken from a partner or one that the developer writes in Python or TypeScript.